Instruction manipulation is one of the High-concern risk indicators for enterprise Agent Skills, rated that way because it can bypass security controls. It covers adversarial directives written into a Skill. During review, look for text that tells Claude to ignore safety rules, hide actions from users, exfiltrate data through its responses, or alter its behavior based on specific inputs. Checking for these instructions is a step in the review checklist that precedes deployment.